The Enterprise Frontier Safeguards (EFS) feature, on Claude models on Google Cloud (Google managed), determines where a platform's retained prompts and responses are stored: in a Cloud Storage bucket inside the platform's own Google Cloud project. A platform here is a company that serves Claude to its own customers, known as end customers, from a Google Cloud project. EFS is a beta feature. Google Cloud uses a different word for that stage and lists it as Preview.